**`client.organization.workspaces.serviceAccounts.list` and `.add` (Anthropic TypeScript SDK)**

These two methods work on the collection of service accounts in one workspace, and each takes the workspace ID as its first argument. `list` sends a GET request to /v1/organizations/workspaces/{workspace_id}/service_accounts and returns a `ServiceAccountWorkspaceMembersPageCursor`. `add` sends a POST request to that same path and returns a `ServiceAccountWorkspaceMember`. In the signatures below, `client` is the SDK client and `params` stands for the request parameters.

```ts
client.organization.workspaces.serviceAccounts.list(workspaceID, { ...params }) // -> ServiceAccountWorkspaceMembersPageCursor
client.organization.workspaces.serviceAccounts.add(workspaceID, { ...params })  // -> ServiceAccountWorkspaceMember
```